Priya's app highlights the sentence in a plain-text product FAQ that supports each Claude answer. The highlight always runs one character too far and grabs the first letter of the next sentence. She assumed the ending number pointed at the quote's last character.

It doesn't. In the Claude API, a citation for a plain-text document has the type `char_location` and locates its quote with two numbers. Both `start_char_index` and `end_char_index` count characters from the start of the document, beginning at 0. `end_char_index` is the first character after the quote, one past the end. A citation with 47 and 95 therefore covers characters 47 through 94, which is 48 characters.

Python slices also stop before their end value, so she can use the numbers unchanged:

```python
quote = faq_text[citation["start_char_index"]:citation["end_char_index"]]
```

PDF citations use page numbers instead of character counts.